Dana asks for the status of a closing and is asked which matter she means, though a colleague at another company never sees that question. The difference is a setting. The closing-checklist skill in the corporate-legal plugin of Anthropic's claude-for-legal repository checks `## Matter workspaces` in the practice-level CLAUDE.md. When `Enabled` is `✗`, the default for in-house users, it uses practice-level context and the matter machinery stays invisible. Dana has workspaces enabled with no active matter, so she is told to run `/corporate-legal:matter-workspace switch <slug>` or say `practice-level`. Once a matter is active, the skill loads its `matter.md` for matter-specific context and overrides, and writes outputs to `matters/<matter-slug>/` under the plugin's config folder. The skill instructs Claude never to read another matter's files unless `Cross-matter context` is `on`.